**Q: If my Clinical Trial Forecast run has no outside access but a prompt says "search the web", I assume the agent works from the project files. Correct?**

Correct. The Clinical Trial Forecast skill, in Anthropic's anthropics/life-sciences repository, runs each step through a sub-agent, and each step's prompt starts with a note on the local source library. When the run has no outside source, the prompt also opens with a note saying that only the project files are available. In that case the skill tells the sub-agent to use the files wherever the prompt says to search the web or query a connector. Whatever the files do not supply is to be written down as a gap.